**Streaming refusals on Claude Haiku 5.5 aren't retried in TypeScript**

*A teammate saw the Python SDK fall back on a streamed Haiku 5.5 refusal. My TypeScript service never does. Bug?*

This is expected. Client-side fallback, the beta SDK middleware that retries refused Messages API requests on your listed models, differs by language here. Refusals from Claude Haiku 5.5 carry no credit token, the token for fallback credit. For that reason the TypeScript, C#, Java, and Ruby SDKs never retry them in a stream.

The Python, Go, and PHP SDKs do retry a streamed Claude Haiku 5.5 refusal, but only before any output. A refusal can therefore reach your streaming code in any of the seven languages, so check the stop reason even with the middleware installed.